An IT administrator at a university lab, Hannah, has been asked to get Claude's feedback running on the researchers' data-pipeline repository. She holds the Claude Ship Admin permission in the lab's Claude organization, but her GitHub account can only read that repository.

Code Review fits the request, but Hannah cannot add this repository yet. Adding a repository to Code Review requires write access to it from the GitHub account connected to Claude. The requirement applies to each repository, so write access on one does not cover another.

Her Claude Ship Admin permission lets her turn Code Review on and change its settings, and the repository access is a separate requirement. Once her connected GitHub account has write access, she can select the repository in the **Add a repository** dialog, reached from **Organization settings > Claude Ship** on claude.ai.